A strategy director at a department store chain has to tell her board why some competitors get real returns from AI while her own company's efforts go nowhere. She wants a written account of what the successful companies do differently.

Anthropic published a document on this question, the Enterprise AI Transformation Guide for Retail. It was announced in the claude.com article "How leading retailers are turning AI pilots into enterprise-wide transformation". The guide identifies three steps that separate the AI leaders pulling ahead from the laggards.

If the board asks what the advice rests on, she can point to its stated basis. Anthropic says the guide draws on its work alongside organizations that are seeing measurable ROI, meaning return on investment. The article introduces the guide and points readers to the full text.